**Lengthening SPIRE token lifetimes without losing Claude API access**

An operator may want SPIRE's signed workload tokens (JWT-SVIDs) to last longer than the built-in 5 minutes. There is room to do so, up to the federation issuer's configured maximum, which Anthropic sets at 1 hour by default. A lifetime equal to that maximum is acceptable, and a longer one is rejected at token exchange. Two places need checking: overrides on individual registration entries, and the server-wide setting `default_jwt_svid_ttl`, where the 5-minute default is written as `default_jwt_svid_ttl = "5m"`.